At a furniture manufacturer, Gareth wants the design and finance teams to reach the company's LLM gateway from Claude for M365 with separate tokens, and he would rather not register a new Entra app.

A bootstrap endpoint fits, because it works with Anthropic's Microsoft Entra application. It is a service of his own that returns per-user configuration to the add-in. He builds it with the `claude-for-msft-365-install` plugin:

```
/claude-for-msft-365-install:bootstrap
```

In the manifest he sets `bootstrap_url` and `entra_sso=1`. The response carries `gateway_token`, and it could equally carry `google_client_secret` or another credential. Before answering, the endpoint validates the Microsoft Entra token's signature, issuer, and audience, so each user receives only their own values. The tokens stay out of extension attributes, the directory fields that colleagues can likely read.